Which cached channel IDs could go stale when a colleague redoes setup by hand? A weather-app team wants to know. Its candidates are `#radar-dev`, a code channel that shows a starting model, and `#support`, which has a Bundle attached.

In the Claude Tag API, a beta for Claude Enterprise organizations only, setting a channel up again in claude.ai with read-only mode off can replace its record and change its `slch_` ID. Both conditions must hold:

1. The channel was set up with no settings, for example by Claude's first use, by adding Claude in Slack, or by a request with no settings.
2. Nobody has since stored a setting on it or attached a Claude Tag Bundle.

The Bundle rules out `#support`. `#radar-dev` may qualify, because a code channel's starting model doesn't count as stored. A reply mode that a person chose in Slack doesn't count either, even when a read returns it.